**The `PostToolUseFailure` hook event**

`PostToolUseFailure` is a hook event type in the Python Claude Agent SDK for handling tool use failures. A hook event is a point at which a developer's hook callback can run. Version 0.1.26 of the SDK added this event, together with two types that go with it: `PostToolUseFailureHookInput` for the input and `PostToolUseFailureHookSpecificOutput` for the output specific to this hook.